Caylent's ACE (Anthropic Consulting and Engineering) practice runs every stage of a customer engagement on Claude Code. ACE customers also have access to DevBench, which is Caylent's internal harness for large engineering backlogs. According to Anthropic's Caylent case study, DevBench compresses hundreds of hours of effort into 10 to 20.